Psychologists and mindfulness practitioners have clients to whom they can recommend an app, and contacting them was a growth idea that Claude proposed to founder Kostiantyn Vlasenko. By his own account, the approach would not have occurred to him. Anthropic's May 1, 2026 profile reported that it worked: after his outreach, practitioners began recommending his stress management app, Respiro.